A warehouse operator is opening its first site near Sacramento, and its in-house counsel suspects the existing rules on lunch breaks and staff expenses may need changes there. The `policy-drafting` skill in Anthropic's employment-legal plugin, from the anthropics/claude-for-legal repository, flags both topics in its table of common jurisdictional differences. According to the skill, California is the outlier on meal and rest breaks, with penalty pay, while most states' rules are minimal. It also says California requires expense reimbursement and most states don't. The skill's design fits this pattern: Claude drafts one core policy that applies everywhere, then adds a short supplement for each state where the rule differs. The counsel would look for California's differences in that supplement, and the whole draft still needs attorney review before use.